Partner solutions for Claude API monitoring come from seven platforms: Vantage, Tempo, Honeycomb, Harness, Grafana Cloud, Datadog and CloudZero. They offer ready-to-use integrations that track Claude API usage and cost without custom code. The integrations supply dashboards, alerting and analytics that help an organization manage its API usage.